A lab director has a half-built feature left by a postdoc who moved on, and must decide whether to throw it away. Brendan MacLean faced this with Skyline's Files View panel, a new interface showing all document-related files, with file system monitoring and drag-and-drop organization. The year-long project sat unfinished after the developer who owned it left. MacLean picked it up with Claude Code, and two weeks later it was done, with all final commits co-authored by Claude. "Prior efforts left in that shape have typically ended up being discarded," he says. In an academic lab like the MacCoss Lab, developers rotate often as students finish degrees and interns leave, and such work-in-progress used to stay shelved.